**A protected path readable through an srt-written entry**

In Anthropic Sandbox Runtime (srt) on Windows (alpha), the profile grant makes parts of the user profile readable to sandboxed commands and excludes protected paths such as credential stores. A protected path that is readable through an access-list entry srt itself wrote is the one profile-grant case that calls for action. It has two causes. A path may carry an allow from an earlier run, be on the exclusion list now, and have an access list that can no longer be written. Alternatively, a directory was granted whole, something beneath it became an exclusion, and the directory cannot be rewritten.